A cabinet maker gave an installer a raise on Wednesday, and the installer went into overtime that same week. Another employee earns one rate in the workshop and a different rate at customer sites. The owner needs to know which rate the overtime is based on.

Both cases are covered in the overtime rules of the payroll-prep skill, part of Anthropic's Small Business plugin. When a rate changes mid-week, the overtime premium (the extra pay for overtime hours) uses the weighted average rate for the week, unless the owner specifies otherwise. Two rates in one week, such as shop versus field, are handled the same way, and Claude says which rates went into the average.

If the cabinet maker wants a different method, he can state it. The plugin's README notes that it does not provide financial, tax, legal or HR advice.